Managing a Wix site directly, running eCommerce operations and working with the CMS (content management system) are three things that Claude users can do through a connection to Wix's platform. An MCP server, meaning a Model Context Protocol server, provides that connection. It comes built into the Wix plugin, which the Claude marketplace lists as "Wix: AI website builder & custom domains".